# Worked example: from an announcement to a rollout plan

Priya administers Claude Desktop on 3P with the Claude API as model provider (`inferenceProvider` set to `anthropic`). Her users can select two models, and some of them work on SSH hosts where she installs Claude Code herself. She reads an announcement that mentions "client-side checks" and "server-side checks" for Auto mode, the mode in which a safety check reviews Claude's actions and blocks risky ones.

She starts by translating the terms. "Client-side checks" is the built-in safety check in Claude Code, which runs Claude Desktop's sessions and reviews actions when the provider doesn't. "Server-side checks" is the provider's own review. The built-in check ends on February 16, 2027, at 10 AM Pacific Time (18:00 UTC), and because this applies to all organizations, hers is included.

Keeping Auto mode working takes two pieces of work before that time. One is confirming that the provider reviews actions for each model that users can select, which means two test runs for Priya. The other is bringing every device to Claude Desktop 19.9903.1 or later.

Her inventory shows several laptops on earlier versions, where Auto mode turns can fail after the check ends. She schedules the SSH hosts first, because she installs Claude Code on them herself, and the laptops after that.

In testing, the first model passes: its diagnostic report has a `verdict` line and no `no_verdict` line. The second model's report shows `no_verdict`, so it doesn't pass, and her users need that model. Priya plans to test it again and writes down the fallback. If the provider still doesn't review actions for that model by the time the built-in check ends, she will turn off **Allow Auto mode** (`autoModeEnabled`).